The night before a school board meeting, principal Álvaro needs three more slides in a deck that already has the district's look. The last time he added slides by hand, a text box hung off the edge.

In Google Slides, the Claude for Google Workspace add-on lets Claude build new slides from the deck's layouts and themes, so they match the rest of the deck. Claude can then check its work and flag elements that overlap or run off the slide, or text that is hard to read. Álvaro opens the deck, starts Claude in the sidebar, and describes the three slides he needs. Anthropic announced the add-on on October 6, 2026, in public beta on all paid Claude plans.